An agent on Claude Haiku 4.5 that sets `budget_tokens` (extended thinking, which is deprecated) won't think between its tool calls unless the request opts in to a beta. The same holds for Claude Opus 4.5, Claude Sonnet 4.5, Claude Opus 4.1, Claude Opus 4, and Claude Sonnet 4. Opting in also works on Claude Sonnet 4.6, where it is deprecated in favor of adaptive thinking. The beta that turns on this interleaving is named `interleaved-thinking-2025-05-14`.